Priya leads security at a penetration-testing firm that holds Specialized Access in Anthropic's Cyber Verification Program. When something looks wrong with an account, her team handles it from memory: someone messages the on-call engineer, and they work out the steps together. Nothing is written down.

That habit does not meet the Cyber Verification Program Security Requirements. For Specialized Access, the Incident Procedure requirement says the customer must maintain a documented procedure for suspected compromise or misuse of the grant. Suspicion is enough to trigger it, and misuse counts as well as a break-in.

Priya needs to write the procedure down and maintain it, covering credential revocation, seat suspension, and notifying Anthropic. The requirements for each access level must be both met and maintained, and Anthropic may request evidence of compliance at any access level.